# How to debug a programmatic tool calling integration

With programmatic tool calling on the Claude API, your tools are called by code that Claude runs in a code execution container. The feature needs code execution tool version `code_execution_20260120` or later. The steps below help you follow what happens between that code and your application.

1. **Exercise each tool alone first.** Test tools independently before you enable programmatic calling. While doing so, check that each one returns string data that Claude can deserialize, and that its description documents the output format clearly. Those two checks are also the remedy when a result is parsed incorrectly later on.

2. **Record every call and every result.** A log of all tool calls with their results lets you trace the flow of a workflow from start to finish.

3. **Read the `caller` field.** It is how you confirm that a given call came from code execution. The distinction affects your reply: a message answering pending programmatic calls may contain only `tool_result` blocks, whereas regular client-side calls allow text after the results.

4. **Watch container IDs across requests.** Reusing a container for multiple related requests maintains state, and monitoring the IDs shows whether the reuse you intended is really taking place.

5. **Look at how the work is grouped.** If the log shows similar operations spread over many code executions, batching them into a single execution where possible is the recommended optimization. Each tool call from code execution still counts individually toward rate limits, the same limits that apply to regular tool calls.